The Claude connector observability dashboard, a public beta Anthropic released on June 8, 2026 for monitoring connectors published in Claude's directory, requires Admin or Owner access on a Team or Enterprise plan. Enterprise plans add one more route. There, Owners can delegate access by means of a custom role that has either the Directory management permission or the Libraries permission.